**Q: I'm new to managing plugins for our Claude Enterprise org. When someone stores a new version, does it go out to everyone automatically, or is there a way to tell that it's held back?**

Check the boolean `served_version_pinned` on the Plugin's `BetaPlugin` object in the Plugins API. The served version is the one claude.ai gives to members. While `served_version_pinned` is false, a new version normally takes over as the served version when it is stored. "Normally" matters here, because a version saved in claude.ai can wait for its content scan first. The field turns true once the served version has been pinned, and pinning can happen in two places: through the Update Plugin endpoint or in claude.ai.